A dashboard, a chart or an on-page diff may be missing from the eval deliverable in the claude-api skill's build-eval workflow, particularly when the lite builder `build-report-lite.mjs` generated it. If the user of the Claude app's eval asks for one, the existing deliverable stays as it is and the new view is added next to it. Replacing the deliverable is not allowed, and neither is proposing the addition unasked. The rules for this extra page are given under "Pages beyond `report.html`" in `shared/evals/report/SCHEMA.md`.